**Q: A Claude response stopped on `tool_use`, and one server tool call in it has no result block. Did that call get dropped?**

It wasn't dropped. In the Claude Messages API, a server tool call that is still missing its result block when the response stops with `stop_reason: "tool_use"` completes in a later response.

The stop reason itself means that Claude is calling a tool. Your application's job is to run the tool and send the result back, as a `tool_result` block in a user message whose `tool_use_id` matches the `id` of the `tool_use` block.

One exception applies: a request that enables Resumable Messages (beta) handles `tool_use` with the Resumable Messages steps instead of these.